Olu works on Windows, where Claude Code can delete files through Bash or through PowerShell. His guard against deletions names only `rm`, and he wonders how to fit `Remove-Item` into the same condition.

In a Claude Code hook, one `if` rule names exactly one tool, so each tool needs its own handler. For his `PreToolUse` group, the matcher `Bash|PowerShell` covers both tools, and two handlers run the same script:

```json
{
  "matcher": "Bash|PowerShell",
  "hooks": [
    {
      "type": "command",
      "if": "Bash(rm *)",
      "command": "powershell.exe",
      "args": ["-NoProfile", "-ExecutionPolicy", "Bypass", "-File", "${CLAUDE_PROJECT_DIR}/.claude/hooks/block-rm.ps1"]
    },
    {
      "type": "command",
      "if": "PowerShell(Remove-Item *)",
      "command": "powershell.exe",
      "args": ["-NoProfile", "-ExecutionPolicy", "Bypass", "-File", "${CLAUDE_PROJECT_DIR}/.claude/hooks/block-rm.ps1"]
    }
  ]
}
```

The first catches Bash subcommands matching `rm *`; the second catches PowerShell commands matching `Remove-Item *`.